Getting JSON back from Claude, or sending it complicated visual material, calls for a look at certain model guides from Anthropic. If you supply your own tools and need JSON from Claude Haiku 5.5, read "Prompting Claude Haiku 5.5." Tools for complex visual inputs are covered in "Prompting Claude Opus 5.5." For JSON on reasoning tasks as well as complex visual inputs, the guide is "Prompting Claude Sonnet 5.5."